Developers who want an agent to go further than one well-crafted prompt can take it, and who use Claude in Microsoft Foundry hosted on Azure, can turn to the tool integrations available there. An on-demand session on claude.com teaches this by constructing workflows from scratch and walking through the most important setup choices, with attention to getting them right at the outset. Haoran Cheng (Product Manager, Microsoft) and Amanda Wong (Applied AI, Anthropic) are the featured speakers, and the webinar's title is "Claude in Microsoft Foundry: Tool Integrations in Practice."